`agent.tool_use` marks a call to a prebuilt agent tool, such as bash or a file operation, in Claude Managed Agents (beta), and `agent.tool_result` holds the result of running it. `agent.mcp_tool_use` and `agent.mcp_tool_result` play the same roles for tools on an MCP server. Each of the two call events carries `evaluated_permission` and, usually, `evaluation`, which show how the call was evaluated. Java and PHP name the first field `evaluatedPermission`, while C# and Go use `EvaluatedPermission` and `Evaluation`.